An accountant at a small firm wants a month-end checklist that runs only when he chooses to start it. He has heard that the reusable templates on his firm's Model Context Protocol (MCP) server are "controlled by the user", and he worries that this means he has to write the wording himself.

He does not. MCP prompts, the templates of messages and instructions that a server exposes to clients, are designed to be user-controlled, and the term describes who decides when a prompt is used. The server exposes the prompt so that the user can explicitly select it. Authorship is a separate matter: the server defines the prompt's content. For the accountant, the developer who maintains the firm's MCP server writes the checklist text as a prompt, and he picks it in his client at month end.